**Q: If Claude makes its edits as tracked changes in Word, can I just accept them all and move on?**

You should read them first. Anthropic's best practices for Claude for Word, the add-in that brings Claude into Microsoft Word, say to always review tracked changes before accepting them. In tracked changes mode, every edit Claude makes lands as a revision that you accept or reject in Word's native review pane, so you can check each change where it sits in the document.

The review step also protects you against tampered files. A document from an external source can hide instructions that manipulate the add-in into modifying critical content such as contract terms or financial figures. Claude for Word is generally available on Pro, Max, Team, and Enterprise plans.